A law office's administrator, Gareth, wanted Claude to look through the partners' mailbox without changing anything, while having a freer hand in the general enquiries inbox that the whole staff shares. He expected one switch for everything.

The Spark plugin for Claude works per mailbox instead. Each account and each shared inbox has its own access level, chosen from three options: read-only, triage or send. The setting lives in Spark Desktop > Settings > AI Agents. Gareth can therefore set the partners' account to read-only and give the shared enquiries inbox triage or send, depending on how much he wants Claude to do there. Write and send access are available only where he has turned them on.